**`client.Beta.Messages.Create`: argument type and return type (Anthropic 13.1.0, C#)**

`client.Beta.Messages.Create` sends a request to the beta Messages endpoint of the Claude API. In version 13.1.0 of the Anthropic C# package, its argument is a plain `MessageCreateParams` taken from the `Anthropic.Models.Beta.Messages` namespace, with no `Beta` at the front of the class name. Its awaited result does carry the prefix and is a `BetaMessage`.

```csharp
using Anthropic.Models.Beta.Messages;

var betaParams = new MessageCreateParams
{
    Model = "claude-opus-5-6",
    MaxTokens = 16000,
    Messages = messages,
};
BetaMessage resp = await client.Beta.Messages.Create(betaParams);
```